On Argo CD, a Secret named after the Application is where setup puts the certificates for the MCP tunnel stack in Claude Enterprise. Expect the step that stores them to execute at every full sync, not just the first one. It is left out if you use a server certificate of your own or if you set `setup.skip: true`. That step is the stack's setup component.